**Q: I noticed Claude Code has `Cd` permission rules. I take it these restrict a tool that Claude calls when it wants to switch folders?**

Not quite. `Cd` isn't a model-invocable tool, which means Claude has no way to call it. The rules govern something you do: they control which directories the `/cd` command can move the session to, and they apply only when you run `/cd` yourself.

In practice, a `Cd` deny rule blocks matching targets, or disables `/cd` entirely if the rule is bare. A `Cd` allow rule limits `/cd` to directories that match your allow rules. If you configure no `Cd` rules, `/cd` prompts you to trust an unfamiliar directory.